If nobody is watching a Claude Managed Agents (beta) session when it pauses for tool approval, it stays paused with no time limit. Plan for a client that either responds to the held call or interrupts the session. Sessions using async tools differ in one way: the agent continues its other work while that one call awaits a decision. Automatically accepting everything, with no person seeing the calls, removes the review and amounts to the `always_allow` permission policy.